A museum's collections manager opens an in-chat gallery widget, asks for every item in the archive, and sees an error that reads "Bad payload: SyntaxError: Unexpected token 'E'". Nothing in it mentions size. The `build-mcp-app` skill's payload-budgeting reference, in the mcp-server-dev plugin of anthropics/claude-plugins-official, explains the chain of events. When an MCP tool result exceeds the host's cap, the host does not pass along shortened JSON; it substitutes a file-pointer string in place of the JSON. The widget, which is the UI rendered inline in chat, then receives non-JSON in its `ontoolresult` handler, and `JSON.parse` throws. The user sees something like that syntax error, with no hint that the result was simply too large.